Tracking updates, explaining what a plugin is for, letting users get support, lowering the support load and fitting the project's goals are five aims that a Claude Code plugin's metadata can serve. In the same order, the matching steps in `plugin.json` are to always state a version, write a clear description, give contact information, link to documentation and pick an appropriate license. These recommendations form the "Metadata" best practices in the plugin-structure skill's manifest reference, a document in the plugin-dev plugin of anthropics/claude-plugins-official.